**I copied a Python pre-warm snippet with `"effort": "high"`. Is that value required, or should I change it?**

It's an example value, and so is the `thinking` setting. Replace both with whatever your real traffic sends. This is the Python SDK call for pre-warming Claude's prompt cache on Claude Opus 5.6:

```python
client.messages.create(
    model="claude-opus-5-6",
    max_tokens=0,
    thinking={"type": "adaptive"},
    output_config={"effort": "high"},
    system=[{
        "type": "text",
        "text": SYSTEM_PROMPT,
        "cache_control": {"type": "ephemeral"},
    }],
    messages=[{"role": "user", "content": "warmup"}],
)
```

Thinking and effort settings are rendered into the prompt, so a mismatch can write a cache entry that your real requests never hit. The `max_tokens=0` argument makes the API write the cache and return without generating output, and `cache_control` marks `SYSTEM_PROMPT` as the end of the cached prefix. Traffic that uses `thinking.type: "enabled"` can't be matched, because `max_tokens: 0` rejects that setting.